A developer who wants Claude to judge for itself whether a prompt needs reasoning, and how deep that reasoning should go, is looking for adaptive thinking. The amount of thinking is chosen dynamically by the model. For Opus 4.6+, Sonnet 4.6+, and the Fable and Mythos 5, 5.1 and 5.2 models, this is the extended thinking mode that Anthropic recommends on the Claude API. PHP SDK code requests it by passing `['type' => 'adaptive']` as the value of `thinking:`.